**Alerting when too few Claude Code runners are left**

*Is there a rule for "runner count dropped too low"? And does it work with autoscaled runners too?*

`ClaudeRunnersBelowFloor` handles the first part. In Claude Code self-hosted environments (public beta on Team and Enterprise plans), this critical Prometheus alert fires when fewer registered, scraped runners than your floor remain for 10 minutes:

```yaml
- alert: ClaudeRunnersBelowFloor
  expr: (count(claude_code_self_hosted_runner_info{namespace="claude-runners"}) or vector(0)) < 2
  for: 10m
  labels: {severity: critical, namespace: claude-runners}
```

Here the floor is `2`, and runners are the processes that execute cloud sessions on your hosts. The rule is for fixed fleets only. With on-demand runners, the count rises and falls with demand, so the alert would go off every time demand is low.